**Reading the multiagent settings of a Managed Agents session**

In the Claude API's beta Managed Agents interface, Create Session (`POST /v1/sessions`) returns a session object whose `agent` field is a snapshot of the agent taken when the session was created. Inside that snapshot, `multiagent` is null for a single-threaded agent. One of its non-null forms has `type: "multiagent_20261001"` and three members: `advisor`, `subagents` and `workflows`.

The `subagents` member answers one question: can the agent spawn session threads? With `type: "enabled"` it can, and the object then carries `inline_agents` and `predefined_agents`. With `type: "disabled"` it cannot.

The `workflows` member has the same two forms but governs a different ability, starting workflow runs. When it is enabled, `inline_agents` says whether a run's plan can define agents of its own, and `predefined_agents` lists the agents that the plan can use. When it is disabled, the agent cannot start a run.

Both members distinguish two kinds of agent. An inline agent is defined at the moment of use, either while spawning a thread or within a run's plan, and it is not saved. A predefined agent is a saved agent. The session reports each predefined agent as a full definition with `id`, `name`, `description`, `execution_identity`, `mcp_servers`, `model`, `skills`, `system`, `tools` and `version`.

The session's own agent and these predefined definitions use the same element types for capabilities. A `skills` entry is either a `BetaManagedAgentsAnthropicSkill`, which Anthropic manages, or a `BetaManagedAgentsCustomSkill`, which a user created. A `tools` entry is one of three types: `BetaManagedAgentsAgentToolset20260401`, `BetaManagedAgentsMCPToolset` or `BetaManagedAgentsCustomTool`.